**Is it enough to resend my mid-chat system instruction once after compaction, then drop it?**

No, it has to stay. On-demand compaction (Claude Messages API beta, header `compact-2026-09-04`) summarizes `role: "system"` messages in the compacted range, so their instructions and any per-message effort level stop applying. To bring one back, state it again in a new `role: "system"` message and order `messages` like this:

1. The `compaction` block, exactly as returned
2. Your next new `user` turn
3. The `role: "system"` message with the instruction or effort level

Keep that third message in your history on every request afterward. This ordering covers the basic loop; where the message goes is a separate question if you keep turns after the block.